Between site visits, an electrical contractor has two minutes to read about her cash position and is thinking about applying for a loan. Step 6 of the cash-flow-snapshot skill, from Anthropic's Small Business plugin, gives a short chat summary, shown in the skill's worked example.

It lists the date range and data sources (in the sample, Apr 23 to Jul 21, 2026, from QuickBooks and PayPal), then the expected, low and high net for the 30-, 60- and 90-day windows. The flagged risks and the confidence band, which is based on historical payment variance, come next.

The closing lines matter for her loan question. The summary says of the forecast: "It is not a substitute for accounting advice — verify with your bookkeeper before making financing decisions."